`request_too_large` is the error, with status 413, that Claude for Government began returning in release 2026.10.14.1 for a chat request or token-count request that is over the size limit for a single request. Its message reads "Request too large" and tells the sender to start a new conversation or to send fewer or smaller attachments.